**Q: Hi! I'm building an adoption report from the Claude Enterprise Analytics API and want file edits, tool actions, skills and artifacts per user. Which object in List User Activity should I read?**

Look in `chat_cowork_unified_metrics`, which has a `chat` object and a `sessions` object. The session counting change of November 20, 2026, placed things as follows for the chats that its gradual rollout had reached:

- Tool actions and file edits counted in `sessions` during the session. `action_count` and `file_edit_count` could be higher or lower.
- Skill and plugin use counted in `sessions`, even on a day with no session.
- Artifact counts could move between `chat` and `sessions`, so read both objects.

A session here runs from Claude's first successful Bash command, file creation, or file edit in the chat until that UTC day ends.